**Q: My script groups Claude Code Security fix sessions by finding and by project, and it crashes on some records. I thought those IDs were always present?**

They aren't guaranteed. On the `claude_code_security_vulnerability_fix_session_created` activity in the Compliance API (`GET /v1/compliance/activities`), two identifiers are optional and nullable. `finding_id` is the tagged ID of the finding that the remediation session was created for, and `scan_project_id` is the tagged ID of the scan project that the finding belongs to. Both are omitted from some events, such as those recorded before the fields were introduced.

Older records are only one example, so don't assume that recent events always include them. Handle missing and null values for both fields. `scan_id` and `session_id` are not marked optional on this activity, so your script can fall back on them.